**Q: C# dev here, and a colleague writes Go. What are the property names for linking a workspace to a customer's bucket and key?**

The C# and Go SDKs use identical names when you create a customer-linked Enterprise Frontier Safeguards (EFS) workspace on Claude Platform:

| Admin API field | C# and Go | Value |
| --- | --- | --- |
| `user_profile_id` | `UserProfileID` | The customer's user profile ID |
| `safeguards_storage` | `SafeguardsStorage` | The registered bucket |
| `transcripts_storage` | `TranscriptsStorage` | The same bucket |
| `external_key_id` | `ExternalKeyID` | The key, if you registered one |

Both letters of `ID` are capitals. Make the call with a credential that can attach storage, and check the values first, because the customer link and any attached key are permanent.